Hana, a marketing analyst learning Python, ran her first request to Claude on Google Cloud's Vertex AI and displayed the result. The answer was buried among technical fields, so she started selecting the sentence with her mouse and pasting it into a spreadsheet.

What she saw is normal. In the Anthropic Python SDK, `client.messages.create` returns a complex response object carrying plenty of metadata. The expression `message.content[0].text` pulls out only the text that Claude generated:

```python
message = client.messages.create(
    model="claude-haiku-4-5@20251001",
    max_tokens=1000,
    messages=[
        {"role": "user", "content": "Define churn rate in one sentence"}
    ]
)

message.content[0].text
```

Here `client` is her `AnthropicVertex` client, the SDK class for Vertex AI. The last line gives clean, readable output without the technical details, and she will use the same pattern often when handling Claude's responses.